`migrate.database.url` in the server values file is the first place to find the connection string when you test a self-hosted Claude Managed Agents backup on Kubernetes. If it isn't set, use `database.url`. The string names your `<database>` and `<role>`. Leave out any password, because the load command prompts for it, and point any certificate path at a copy on the machine where you run the command.